**Q: There's a long token under a `signature` key in Claude's thinking block. What is it, and can I tidy up the thinking text before I send the message back on the next turn?**

Leave the thinking text as it is. When extended thinking is enabled, Claude returns its reasoning in a thinking block, and each thinking block includes a cryptographic signature under the `signature` key. That signature ensures the thinking text hasn't been modified when you include the message in future conversation turns. If you modify the thinking text, signature validation will fail. Shortening or rewording the reasoning counts as modifying it, so an application that continues a conversation with Claude on Vertex AI should pass the thinking block back unedited.